**Q: What's the agent layout in the main review step of `/code-review`, and which models fill which roles?**

The code-review plugin's `/code-review` command, from Anthropic's anthropics/claude-plugins-official repository, launches 4 agents in parallel that review the changes independently. Agents 1 and 2 are sonnet agents that audit the changes for compliance with CLAUDE.md, the repository's guideline files. Agents 3 and 4 are Opus bug agents. Every one of them is told the PR title and description, which gives context on the author's intent. Each agent returns a list of issues, and each issue carries a description along with the reason it was flagged, for example "CLAUDE.md adherence" or "bug".